After a database mishap wiped an afternoon of chats, the developer of a board game rules helper had a hopeful idea: the API kept sending those conversations to the backup model, so perhaps that memory held the transcripts too.

It doesn't. The memory belongs to sticky routing in Claude API server-side fallback (beta header `server-side-fallback-2026-07-01`), which sends later requests of a conversation straight to the fallback model that answered. For this purpose the API stores two things: a hash of the conversation's start and the model's ID. The content isn't stored. A later request matches when it sets `fallbacks`, names the same model and starts with the same `system`, `tools` and messages. Under zero data retention (ZDR) or with customer-managed encryption keys, nothing is recorded, so those requests have no sticky routing. The helper needs its own backup of chat history.